**Wildcard certificates on the MCP tunnel proxy**

A wildcard server certificate on a Claude Enterprise MCP tunnel's proxy covers the hostname of a newly added route, such as a route named `auth` for an OAuth authorization server. The certificate from the tunnel's setup component is of this kind. A proxy that uses any other type of server certificate needs a renewal, and the renewed certificate has to cover the new route's hostname too.